`basic_summarize(text, max_tokens=8192)` is the first summarization function in the Claude Cookbook guide "Summarization with Claude". Written with the Anthropic Python SDK, it builds a prompt from a bullet-point instruction, the document text and a request for `<summary></summary>` tags, then sends one user message to `claude-sonnet-5-5`. The `get_text` helper in the last line concatenates the response's text blocks.

```python
def basic_summarize(text, max_tokens=8192):
    prompt = f"""Summarize the following text in bullet points. Focus on the main ideas and key details:
{text}
Wrap your entire summary in <summary></summary> tags.
"""
    response = client.messages.create(
        model="claude-sonnet-5-5",
        max_tokens=max_tokens,
        system="You are a legal analyst known for highly accurate and detailed summaries of legal documents.",
        messages=[{"role": "user", "content": prompt}],
        stop_sequences=["</summary>"],
    )
    return get_text(response).split("<summary>", 1)[-1].strip()
```